A two-person company sells a lesson-planning app to music schools and has no provisioning scripts. The founder, who is the Organization Admin, has Anthropic's approval, accepted terms and a connected storage bucket, and wants to set up the place where customers' requests will run by clicking through a web page.

The Claude Console handles this for Enterprise Frontier Safeguards (EFS). In the organization that carries customer traffic, she opens the Workspaces page and follows **Create workspace**. She selects **Enterprise Frontier Safeguards**, picks her bucket for both storage settings, and picks her customer-managed key if she uses one, knowing that attaching a key is permanent. Anthropic Human Review will be off in that workspace. One case needs no such workspace: if every customer holds its own key and bucket, the company skips this step. These steps are for Claude Platform; Amazon Bedrock has separate instructions.